**Q: If last night's data is missing, I assume the Claude for Manufacturing morning report just falls back to yesterday's numbers without fuss. Right?**

No. The daily-production-report skill in the Claude for Manufacturing plugin instructs Claude never to silently reuse yesterday's data. Its stated reasoning is that a production report built on stale data is worse than no production report, because it gets believed and acted on.

The skill also covers the opposite clock problem. A data source whose timestamps run later than the current time is flagged `future_timestamp`. For that source, the report says that its dates can't be trusted and gives it no age at all.